The legal-clinic plugin (Claude for Law School Clinics, in Anthropic's claude-for-legal repository) keeps its working records in three fixed places:

```
legal-clinic/
├── deadlines.yaml
├── handoffs/
│   └── [YYYY-term]/
│       ├── _summary.md
│       └── [case-id].md
├── client-comms/
│   └── [case-id]/
│       └── log.md
```

`deadlines.yaml` is the operational deadline ledger. Each `handoffs/[YYYY-term]/` folder holds one semester's handoff memos, made up of a `_summary.md` and one file per case. Each case's communication log is at `client-comms/[case-id]/log.md`.